**`deletion_not_run` on a Compliance API file delete. Retry or give up?**

The error code alone doesn't settle it; read the `x-should-retry` response header. This 503 comes from project and file deletes in the new projects experience, and the header can go either way.

- `x-should-retry: true`: resend with exponential backoff. Be prepared for several attempts, because the condition can last for a while.
- `x-should-retry: false`: don't resend. Another attempt gets the same response.

The code itself is in `error.details.error_code`, alongside the type `overloaded_error`. In both cases the failed request deleted nothing. An earlier call might already have removed the project, so check for that, and if the content still needs deleting, contact your Anthropic representative with the `request-id` response header.